Archived, deleted and failed sessions lose their `/workspace` volumes on different schedules in a Docker Compose stack of self-hosted Claude Managed Agents. The stack removes an archived session's volume, with every file in it, within about 1 hour, and a deleted session's volume within about 2 hours. A session ended by a failure follows its own clock: its volume is removed 7 days after the last turn, even if you archive that session.